`sensitivity_labels` and `content` are always present in the `file` object of an Inference hooks file frame, the upload check request for Claude Enterprise organizations (file checks are in beta). The first reports what Anthropic found when it looked for labels. The second holds the file itself or why it isn't sent. With **Send file content** off, the two fields look like this:

```json
{
  "sensitivity_labels": {
    "type": "found",
    "labels": [
      {
        "type": "mip",
        "label_id": "33333333-3333-3333-3333-333333333333",
        "entra_tenant_id": "44444444-4444-4444-4444-444444444444"
      }
    ]
  },
  "content": {
    "type": "not_sent",
    "reason": "not_enabled"
  }
}
```